**Q: A marketplace plugin I installed in Claude Code is now sitting under a "Not used recently" heading. What triggers that? And why does my coworker at another company never see the heading?**

The **Installed** tab of Claude Code's `/plugin` panel moves an enabled marketplace plugin that you installed under **Not used recently** once it has gone unused for at least 14 days and 10 sessions. Both thresholds apply. Open the plugin's details and you'll also find the time it was last used.

One possible reason your coworker never sees it is an organization setting. When a user's organization sets `strictKnownMarketplaces`, Claude Code shows neither the **Not used recently** header nor the last-used time.